A search that breaks and a search that finishes with zero hits mean different things, and Claude Code flags the first case explicitly. After a failed search, you can't conclude that the thing you searched for is absent, because matches could exist that were never reported. Claude Code says so with the tool error `The search failed, so this is not a "no matches" result: matches may exist`.